**Q: Where should a life sciences AI rollout begin: demos or something else?**

With listening. Anthropic's Enterprise AI Transformation Guide for Life Sciences says the most successful AI rollouts begin by listening rather than with technology evangelism. It suggests three questions: Where do scientists lose time to manual assembly work? Which workflows feel broken? What keeps regulatory teams compiling submissions late into the night?

The guide gives reasons for starting from these pain points instead of from the technology. Doing so builds trust and makes sure the strategy addresses real needs. It also changes how scientists respond, because when they see AI aimed at the problems that frustrate them daily, they become advocates rather than skeptics.